**Getting the same MCP server deployed across all the different clients our teams use has been a headache. Is that too operational for a protocol group to care about?**

It is in scope for the Model Context Protocol (MCP) Enterprise Interest Group, under the heading of configuration portability and deployment. The group discusses the challenges of deploying MCP servers across heterogeneous client environments, which is the mixed-client situation you describe, along with multi-tenant configuration patterns and enterprise-scale rollout practices. One boundary applies: the group does not provide general MCP support or onboarding. It focuses on enterprise deployment challenges rather than introductory topics, and it uses them to identify gaps at the protocol level.